`fallbacks: [{model: "claude-opus-4-8"}]` is one of two pieces that enable server-side refusal fallbacks for Claude Fable 5.2 in the Anthropic Ruby SDK. It names Claude Opus 4.8 as the fallback model for a refused request. The other piece is the beta header `server-side-fallback-2026-07-01`. Both belong on the beta messages call, and they apply only on providers with server-side support.

```ruby
response = client.beta.messages.create(
  model: :"claude-fable-5-2",
  max_tokens: 16000,
  fallbacks: [{model: "claude-opus-4-8"}],
  messages: [{ role: "user", content: "Solve: 27 * 453" }],
  betas: ["server-side-fallback-2026-07-01"]
)
```